**Can I use the Hugging Face Skills plugin in Claude Code without signing up for anything at Hugging Face?**

No. Hugging Face Skills requires a Hugging Face account, along with an HF_TOKEN, which is the token used for authentication. The plugin's listing in the Claude plugin marketplace states this as a requirement for the plugin and names no exceptions for particular skills. The plugin provides core Hugging Face Hub operations through the hf CLI (command-line interface), including repo management, jobs, datasets, models and Spaces, and its listed key features include automatic model saving to the Hub. Have the account and the HF_TOKEN ready when you set it up.